Crossword puzzles for a daily app are checked by an agent against the publisher's own uploaded word lists. The editor wants it to keep its general tools but neither search online nor open web pages.

With Claude Managed Agents, each web tool in the agent toolset has its own switch. In the Claude PHP SDK (1.0.0+), they go in the toolset's `configs:` array, inside the `tools:` argument of `$client->beta->agents->create()`:

```php
BetaManagedAgentsAgentToolset20260401Params::with(
    configs: [
        BetaManagedAgentsWebFetchToolConfigParams::with(enabled: false),
        BetaManagedAgentsWebSearchToolConfigParams::with(enabled: false),
    ],
)
```

All three classes are imported from `Anthropic\Beta\Agents`. One entry covers `web_fetch` and the other `web_search`, so turning off both takes two entries. `enabled` should be set to true only when the job as described needs the web; general-purpose or open-ended jobs keep both off.